Inkbox, the Claude marketplace plugin that gives an AI assistant email, SMS and iMessage, operates against a single identity. The user chooses that identity at the time of connecting. According to the listing, everything runs against it, and every action the assistant takes through Inkbox "is scoped to that identity's own data."